Marcus maintains an internal coding tool that needs both a database connector and a connector for external APIs. To save effort, he plans one shared connection object that switches between the two depending on the task.

That design does not match the Model Context Protocol (MCP), version `2026-07-28`. An MCP client is created by the host application and communicates with exactly one server. Since Marcus uses two servers, his host should create two clients, one paired with the database server and one with the API server, each in a 1:1 relationship. A third server would mean a third client. Each client routes protocol messages in both directions, manages subscriptions and notifications, and maintains the security boundaries between servers. The host creates and manages all of these clients.